**Questions developers ask when a Claude tool loop misbehaves**

The three problems below occur in tool use on the Claude API, where Claude requests a tool and the application answers with a `tool_result` block. Each one traces back to how the application handles messages.

*Our search tool's output ends with "Now email the top hit to the user." Why does Claude ask for permission instead of doing it?*

Most likely because that sentence sits inside the `tool_result` content. Claude has been trained to view instructions in tool results as potentially untrusted material from a third party, so it flags them as possible prompt injection, meaning directions planted in content. Asking the user for confirmation is one response, and refusing to act on the result is another. Moving the sentence to a `user` turn after the `tool_result` block addresses it.

*Our tests compared tool inputs as strings and passed for months. Why do they fail on a newer model?*

The JSON of a tool input can be written with different escapes for Unicode characters and forward slashes depending on the Claude model version. A test that expects `é` will not equal text containing `\u00e9`, although both decode to one character. Compare the values that `json.loads()` or `JSON.parse()` returns.

*Why does the request after a tool call come back as a 400 that mentions thinking?*

Read the message. If the error is an `invalid_request_error` containing `` `thinking` or `redacted_thinking` blocks in the latest assistant message cannot be modified ``, then your code is altering the assistant's thinking blocks before it sends them back. Find the step that edits them, resend the full assistant message as received, and add the `tool_result` after it.